The Zoom Cobrowse SDK is a JavaScript library for real-time co-browsing. In a co-browsing session, a support agent watches a customer's browser activity live. The zoom-cobrowse-sdk skill in the partner-built Zoom plugin (Anthropic's knowledge-work-plugins repository) describes the library as pure JavaScript and lists "No Plugins" among its features, meaning that it works without any browser extension.